**What goes in `{id}` for `/v1/organizations/external_keys/{id}`?**

*First week with Claude Platform on AWS. I expected some generated identifier here. And which permissions do these key endpoints check?*

The `{id}` segment is the AWS KMS key's ARN, URL-encoded. These routes handle your organization's customer-managed encryption key registrations, and five `aws-external-anthropic` IAM actions cover them:

- `RegisterKey`: `POST /v1/organizations/external_keys`
- `ListKeys`: `GET /v1/organizations/external_keys`
- `GetKey`: `GET /v1/organizations/external_keys/{id}`
- `UpdateKey`: `POST /v1/organizations/external_keys/{id}`
- `DisableKey`: `DELETE /v1/organizations/external_keys/{id}`

All five operate at account scope. Putting a workspace ARN on them has no effect, so write `Resource: "*"` in the statement.